**Q: For OAuth over a Claude Platform MCP tunnel, I figured every URL in `/.well-known/oauth-authorization-server` should use the tunnel domain. Correct?**

All but one. In the split-endpoint setup for MCP tunnels on Claude Platform (research preview), `authorization_endpoint` stays on your existing allowlisted hostname, because the user's browser requests `/authorize` there. The `issuer`, `token_endpoint` and `registration_endpoint` values point at the tunnel host, so Anthropic's back end reaches your authorization server through the tunnel. The response also lists `S256` as the supported code challenge method:

```json
{
  "issuer": "https://auth.<tunnel-domain>",
  "authorization_endpoint": "https://<your-allowlisted-host>/authorize",
  "token_endpoint": "https://auth.<tunnel-domain>/token",
  "registration_endpoint": "https://auth.<tunnel-domain>/register",
  "code_challenge_methods_supported": ["S256"]
}
```

The `auth` hostname goes with the `auth` route you add to the proxy's `routes`.